Priya leads a small backend team and keeps a sticky note with three long model IDs that everyone is supposed to use in Claude Code. People mistype them, and she would rather have the short names point at the right versions.

Claude Code has short model aliases (`opus`, `sonnet` and `haiku`), and an environment variable pins the model ID behind each one. `ANTHROPIC_DEFAULT_OPUS_MODEL` controls `opus`, `ANTHROPIC_DEFAULT_SONNET_MODEL` controls `sonnet`, and `ANTHROPIC_DEFAULT_HAIKU_MODEL` controls `haiku`. Values under the `env` key of a `settings.json` file apply every time `claude` runs, so each teammate adds this block with the real IDs:

```json
{
  "env": {
    "ANTHROPIC_DEFAULT_OPUS_MODEL": "<opus-model-id>",
    "ANTHROPIC_DEFAULT_SONNET_MODEL": "<sonnet-model-id>",
    "ANTHROPIC_DEFAULT_HAIKU_MODEL": "<haiku-model-id>"
  }
}
```

The pins reach further than the aliases: `opusplan` uses the Opus and Sonnet values, and background functionality uses the Haiku value.